`code_execution_20250522` is the legacy version of the code execution tool, which gives Claude a sandboxed container through the Claude API. Its capabilities are limited to Python only. The current versions, starting with `code_execution_20250825` and continuing through `code_execution_20260120` and `code_execution_20260521`, support Bash commands and file operations inside the sandbox.